**"Resolved" arrived before "created"**

At a logistics firm, Owen's agent receives shipment updates at a callback address. Now and then a later update lands before an earlier one, and his timeline comes out scrambled.

This follows from webhook mode of the Model Context Protocol (MCP) Events extension (SEP-3415, created 2026-10-05, status Final), in which the server POSTs signed events to a registered URL. Webhook order is best-effort: each event is retried independently, so concurrent requests and retries can reorder arrivals. Clients that need ordering use the `timestamp` field, which is what Owen should sort on.

The other two modes differ. Poll (`events/poll`) and push (`events/stream`) deliver events within a single subscription in the order the server produces them. No mode guarantees ordering across subscriptions, so if Owen merges two subscriptions he cannot rely on arrival order whichever mode he picks.